**Adding a version to a skill and listing its versions**

Giving a skill a new version in the Claude platform's Skills API means sending **POST** to `/v1/skills/{skill_id}/versions`, with the skill's ID in place of `{skill_id}`. That call is Create Skill Version. A client that wants to see the versions of the skill sends **GET** to that same path, and this second call is List Skill Versions.

```
POST /v1/skills/{skill_id}/versions
GET  /v1/skills/{skill_id}/versions
```